Scope `org:admin` has three properties that matter when calling the Workload Identity Federation (WIF) endpoints of the Claude Admin API. It is mandatory, because every request to those endpoints authenticates with an OAuth bearer token that carries it. It is restricted, because Anthropic grants it only to users and service accounts holding the admin role. It is also broad: it gives access to the entire organization, and a workspace binding has no effect on the WIF endpoints.